**Two quote marks where the reasoning should be**

Logging a Claude Messages API response from `claude-opus-5-6` can reveal a first block like this one, with the answer arriving afterward in a `text` block:

```json
{"type": "thinking", "thinking": "", "signature": "EosnCkYICxIMMb3LzNrMu..."}
```

The blank field is expected. Unless a request asks otherwise, the API hides the text of Claude's reasoning and returns only the `signature`, which holds that reasoning in encrypted form. This is what a thinking block looks like under default settings.